**Keeping an idea close to what its originator meant**

Ideas drift in a traditional SDLC because nobody can act on them until they have passed through backlog entries, user stories, story points, and refinement meetings. Every handoff gives the idea a new owner, so engineering receives something several steps away from the original meaning. Anthropic's AI-native SDLC playbook has the originator work through the idea with Claude, with no need to persuade someone on the product team to write it up, and it encodes repeat processes as skills. The brainstorm is recorded as a Markdown proto-spec called `intent.md`.